The `output-300k-2026-03-24` beta header raises the output limit for Claude Haiku 5.5 on the Message Batches API. With the header included, a batch request to `claude-haiku-5-5` supports up to 300k output tokens. This capability is in beta and applies to the Message Batches API. The limit on the synchronous Messages API for the same model is 128K output tokens.